`is_enabled` is a read-only boolean on each spend limit returned by `GET /v1/organizations/spend_limits`, the beta List Spend Limits endpoint of the Claude API. On the `organization` limit, it is `false` when extra usage is switched off for the organization. The limit's `amount` is kept in that state and applies again when extra usage is switched back on. For all other limits, `is_enabled` is always `true`.